A robotics company's firmware and web teams want different Claude Code configurations. The platform engineer has been posting setup instructions on a wiki, and wants to control the settings centrally from a script.

The Claude Code Managed Settings API, in beta, does this with an Enterprise Admin API key holding the right scopes (named permissions). `read:claude_code_managed_settings` reads whether managed settings apply organization-wide or by group, the group order, each group's settings, and the default settings for everyone else.

`write:claude_code_managed_settings` changes the organization-wide or by-group choice and the group order. It creates, replaces and deletes each group's settings, and it sets, replaces and clears the defaults.

The engineer can switch to by-group settings, create them for both teams, and set defaults for the rest. Both scopes act only on the organization the key is created in, so a linked sister organization is out of this key's reach.